`Enabled = false` on the two web tool configuration types switches off web access for a Claude Managed Agents (beta) agent in the Anthropic C# SDK. The types are `BetaManagedAgentsWebFetchToolConfigParams` and `BetaManagedAgentsWebSearchToolConfigParams`, and both go in the `Configs` list of the agent toolset. Turn either tool on only when the agent's job needs the web.

```csharp
var toolset = new BetaManagedAgentsAgentToolset20260401Params
{
    Configs =
    [
        new BetaManagedAgentsWebFetchToolConfigParams { Enabled = false },
        new BetaManagedAgentsWebSearchToolConfigParams { Enabled = false },
    ],
};
```